**I'm giving Claude Fable 5 a spec and letting it build for a long stretch. Is there a recommended sentence or two for recurring checks? I'd rather not write my own.**

There is. Anthropic suggests this instruction for long-running Claude Fable 5 tasks:

```text
Establish a method for checking your own work at an interval of [X] as you build. Run this every [X interval], verifying your work with subagents against the specification.
```

Replace `[X]` and `[X interval]` with the cadence you want. The wording asks the model to devise the checking method, to repeat it throughout the build, and to measure the results against your specification. Keep the mention of subagents (separate agents that handle delegated work), because verifier subagents with a fresh context tend to outperform self-critique.